A client who calls themselves "moderate" or "conservative" has given no band for a figure to fall within, so no verdict can be computed from the word. It is placed in quotation beside the figure as context, and the advisor reads the two together and decides. Numeric statements like "keep equity under 70%" or "no more than a 15% drawdown" do work as references. Either kind is quoted as stated and dated, being weaker than a policy document. These rules for captured risk tolerances come from the portfolio-rebalance-review skill in Anthropic's Claude for Financial Advisors plugin.